**Q: Newish to agents. I wrote my own tool-use loop for Claude in TypeScript, and users stare at a blank screen during each turn. Is there a known pattern for adding streaming without giving up the loop?**

Yes, it's called the Streaming Manual Loop. In the Anthropic TypeScript SDK, each turn of your tool-use loop pairs `stream()`, which supplies live output, with `finalMessage()`, which supplies the complete `Anthropic.Message` for the loop to act on. The streaming part of one turn, with tool definitions and tool handling left out:

```typescript
const stream = client.messages.stream({
  model: "claude-opus-5-6",
  max_tokens: 64000,
  messages,
});
stream.on("text", (delta) => process.stdout.write(delta));
const message = await stream.finalMessage();
```

Users see text as it arrives, and your loop continues from `message`.